**Q: I'm new to the admin side of Claude Enterprise. We've tagged a few projects with our charge codes, but I can't figure out where the totals actually show up. Where should I be looking?**

Look under Usage > Spend by project. That is where Claude Enterprise groups spend by project tag, the beta feature announced on November 6, 2026, for labeling projects with charge codes or client-matter numbers. In Anthropic's example, the Spend by project view is grouped by a tag called cost_code, and each cost code appears with its share of spend. If a total looks lower than you expected, note that spend from before a tag was set isn't tagged, and neither is work done outside a project.